"⚠️ AI component detected — needs AI governance triage before launch review." This flag tells product counsel that an upcoming launch appears to involve AI and should go through AI governance triage first. It is meant to be attached to any launch ticket matching the AI governance trigger keywords, for example "generative" or "embeddings". The instruction to add it comes from the definition of the launch-watcher agent in the Product Counsel Plugin of Anthropic's claude-for-legal repository.